**Q: We expose Claude through our gateway under our own routing names, some with no version number in them. How do I tell Claude Desktop which real model sits behind each name?**

Use `behavesAs`. In Claude Desktop on third-party (3P), add each routing alias as an entry in `inferenceModels`, the explicit model list, and set that entry's `behavesAs` to the ID of the Claude model the alias routes to, for example `claude-sonnet-5`. This needs Claude Desktop 4.29.0 or later. When the alias has no model version in it, users get the **Effort** control of the model you named, and sessions assume that model's context window. Aliases that contain a model version are a separate case, covered in Anthropic's guidance titled "Map an unrecognized model ID to a Claude model".